A software architect is comparing notes on whether companies keep the model they launched an agent with or switch later. He recalls that Morgan Stanley runs an agent for month-end mismatches and asks which model sits behind it. Anthropic's article of December 18, 2026 gives two answers, one current and one planned. The agent, which helps Morgan Stanley's controllers (finance staff who trace why records don't match) investigate differences called breaks, was developed using Claude Sonnet 4.6 and was in production. Morgan Stanley planned to move it to a more powerful model, Claude Opus 5.5. As of that date the move was a plan, so his notes should list Sonnet 4.6 as the model used to build the agent and Opus 5.5 as the intended next one.